The report structure in the equity-research earnings command of Anthropic's anthropics/financial-services repository assigns three topics to its thesis update on pages 6-7: what has changed, risks and catalysts, and the investment recommendation. Its valuation pages, 8-10, cover an updated DCF (discounted cash flow) or comps (comparables) if material, the price target justification, and scenario analysis.